Priya runs a six-person marketing group that has just started sharing one AI agent. After two weeks, some jobs are done twice, others are dropped, and the agent keeps missing background that everyone else takes for granted. She wants a short checklist for diagnosing what is wrong.

Claude Academy's course "Building Effective Human-Agent Teams" gives her one. It teaches four principles of healthy human-agent teams, meaning teams where people and AI agents work together:

1. Clear roles
2. A written north star, the goal the team is working toward
3. Gradual release
4. The right information access

Priya can hold her team against each principle in turn. Duplicated and dropped jobs point to roles, and the missing background points to information access. The course also has learners explain how work changes when a team moves from single-player AI to multiplayer AI.